**Finding recipes for Claude products other than the Agent SDK**

Not every project uses the Claude Agent SDK, and guided recipes are not limited to it. A developer who arrived through the Python notebooks of the Agent SDK series but needs a recipe for another Claude product should look at the larger collection that contains that series. Recipes across Claude products are gathered in the full Claude Cookbook.